**Q: Can't I just tag a session's metadata with the policy profile it should get in the openshell-policy quickstart?**

No. The openshell-policy quickstart in anthropics/claude-quickstarts reads nothing in a session's or an agent's metadata. The profile, which holds the network limits for one kind of agent, comes from the environment. Each kind of agent runs in a self-hosted environment of its own, and the operator maps that environment to a profile on the sandbox host:

```sh
agentpolicy environment set <env_id> <name>
```

An environment that nobody mapped gets no worker. Whoever creates a session chooses its environment, and so its profile. For that reason, list the agents a profile admits under `profiles.<name>.agents` in `agentpolicy.yaml`.